tres-report-analyzer, a skill in the TRES Finance plugin for Claude Code, lays out its work on an uploaded XLSX report as three steps. Step one identifies the report type from the file's tab names and column headers. Step two runs an analysis script that performs checks specific to that report. Step three presents the findings in a structured summary, placing the most important items first.